**Validating Claude Sonnet 5 code-review prompts with recall or F1**

Recall measures how many real bugs a reviewer reports, and F1 score combines recall with precision. These are the metrics to check while tuning code-review prompts for Claude Sonnet 5. The recommended method is to iterate on the prompt against a subset of your evals or test cases and validate that recall or F1 actually improves. The check is relevant because a harness tuned for an earlier model might initially show lower recall on Claude Sonnet 5.